No editing of skills takes place when an existing commerce agent is moved onto the anthropics/commerce-agents reference. In that reference, one model owns each conversation and its procedures are kept as skills. Those skills are copied over as they are, without changes. The instruction comes from Step 4, "Convert a row", of the `/review-commerce-agent` command, which belongs to the commerce-builder plugin for Claude Code.